**Code sessions in a Claude Desktop on 3P export**

A Claude Desktop on third-party (3P) export, the zip file that takes a user's data to a new device, moves Code sessions and Code scheduled tasks. Before importing, the user must copy their folders to the new device and trust them. Files attached to Code sessions don't move, so the user attaches them again. On Windows, Code sessions and Code scheduled tasks whose folder is on a mapped network drive don't move.